**Q: I keep seeing references to a "2026 State of AI Agents Report." Who made it, and what is it based on?**

The report rests on a survey that Anthropic ran in partnership with the research firm Material. The survey reached over 500 technical leaders, drawn from across industries and from companies of different sizes. It set out to learn two things: how organizations were deploying AI agents at the time, and where those leaders saw opportunity ahead. Anthropic summarized the results on December 9, 2025, in an article titled "How enterprises are building AI agents in 2026," which points readers to the full 2026 State of AI Agents Report.